Getting a list of integrations and getting the sync status of an integration job are each handled by a tool that Claude can use with Braze. The first is `get_integration_list` and the second is `get_integration_job_sync_status`. Both belong to the Braze connector, which gives Braze marketers access to Braze tools across 16 categories from Claude.